**Matching a thread error code to its type in the Claude Messages API**

A client that reads a thread-related error code from the Claude Messages API can trace it back to a named object. The code `"thread_not_found"` belongs to `ThreadNotFoundErrorDetails`, and `"thread_fingerprint_mismatch"` belongs to `ThreadFingerprintMismatchErrorDetails`. For `"thread_continue_in_flight"` the type is `ThreadContinueInFlightErrorDetails`, while `"thread_already_continued"` identifies `ThreadAlreadyContinuedErrorDetails`. In all four cases the `error_code` string is the whole content of the object.

```json
{"error_code": "thread_already_continued"}
```